**Q: We're on GitLab, not GitHub. I assumed Claude Tag would clone our projects exactly the same way. Does it?**

GitLab works through a different route. An admin connects GitLab to Claude Tag with an access token, and Claude then works through the GitLab API. With that connection, Claude can read projects, manage issues, and comment on merge requests when you ask from Slack. Cloning a repository is what the GitHub connection provides, so don't assume that workflows built on a clone will carry over to GitLab unchanged. Plan your GitLab requests around those three API activities, and ask an admin to set up the token if your channel doesn't have the connection yet.